Only the `gateway` provider lets a self-hosted Claude Managed Agents server run with streaming off, so a server on another provider has to switch to it first. The switch has a prerequisite: remove any settings that `gateway` doesn't accept, such as `inference.model_fallback`. If such a setting remains, the server won't start. Remove the settings, switch providers, and then set `inference.gateway.streaming` to `false` and apply the change. The gateway's and proxies' read timeouts should be raised before all of this.